**How to adopt a new model in Claude Managed Agents**

Anthropic's Claude Managed Agents, a suite of APIs for building and deploying agents in production, is organized around three resources:

- An **agent** is a configuration made up of a model, a prompt, a set of tools and the guardrails around them.
- An **environment** is the execution context: the sandbox container, its networking rules and its pre-installed packages.
- A **session** is one run, which pairs an agent with an environment and gets its own isolated sandbox instance.

The model is one part of the agent configuration. When a new model comes out, Anthropic describes a three-step routine:

1. Update the agent so that it uses the new model.
2. Rerun your evals, the evaluations your team uses to check how the agent performs.
3. Ship the improvement.

Anthropic says that a team completes these steps without touching the underlying architecture. This contrasts with building an agent loop directly on the API, where the developer was responsible for building and deploying scaffolding that may need tuning as models evolve.

The upgrade routine accompanies a wider observation from Anthropic's Applied AI team about how builders spend their effort. Teams on Managed Agents, it says, now put the time they formerly spent on production infrastructure into what sets their agents apart, namely context management and fitting the experience to their users.

Both claims come from "The evolution of agentic surfaces: building with Claude Managed Agents," an article on claude.com. Its authors are Isabella He and Gagan Bhat, who work on the Applied AI team at Anthropic as Members of Technical Staff.